**Provisioning and the lockfile in the CopilotKit finance assistant**

The copilot-kit-ag-ui quickstart in anthropics/claude-quickstarts defines its Claude Managed Agent as files. The agent lives under `agents/` and its container under `environments/`. Provisioning turns those files into hosted resources, and one command of the `ant` CLI does it: `ant apply --yes agents environments`. After creating the cloud environment and the agent, the command writes their IDs to a lockfile named `claude-lock.json`. A repeat run has no effect until a file changes.

The command has to authenticate, and it accepts an `ant auth login` profile or an `ANTHROPIC_API_KEY` exported in the shell. A `.env` file is not among the places it looks.

At boot, the quickstart's server loads the IDs from `claude-lock.json`. When the lockfile is absent, it falls back to three environment variables: `ANTHROPIC_ENVIRONMENT_ID`, `ANTHROPIC_AGENT_ID` and `ANTHROPIC_AGENT_VERSION`. This explains the boot error `No agent configured`. It appears when both routes are empty, that is, when `ant apply agents environments` has not been run in that directory, leaving no `claude-lock.json` there, and the three variables are unset.

Creating the environment can also collide with an earlier one. If the workspace already holds an environment named `quickstart-copilot-kit-financial-assistant-env`, `ant apply` answers with a 409 on the environment. The remedy is a small file edit: give `name` a different value in `environments/financial-assistant.yaml`.